Before moving its dispatch assistant from Claude Opus 5.5 to Claude Opus 5.6, a courier company wants an ordered plan for code that tinkers with chat history. The target is the prefix check, which by default returns a 400 error if the `system` prompt, `tools`, or messages before a returned thinking block have changed. Preparation takes five steps:

1. Find the edits that the code makes to earlier turns.
2. Replace each edit with its append-only pattern.
3. Send every thinking block back in its original position, including empty blocks and progress updates (the `thinking` blocks that hold text between tool calls).
4. Pin MCP tool lists (beta) if the code uses the MCP connector.
5. Run the prefix check test on Claude Opus 5.6.

Testing can begin on Claude Opus 5.5, but that run doesn't cover progress updates or MCP tool lists.